**Carrying unfinished work into tomorrow without re-explaining it**

A task that slipped today should show up in tomorrow's plan, and the user shouldn't need to restate the background every morning. Claude Cowork can handle this by letting prior runs supply the context: every run reads the previous day's file, and the evening wrap becomes input for the following morning's briefing. This chain of runs is how the "Daily bookends" workflow from Claude Academy is designed.